**Q: Is there a cap on how many plugins I can put in a Claude Tag bundle via the API?**

Yes, when the update adds something. In the Claude API's beta Update Bundle Plugins endpoint for Claude Tag (`POST /v1/organizations/claude_tag/bundles/{bundle_id}/plugins`), the `plugin_ids` array can hold at most 200 distinct entries if the request adds an entry. An update that adds an entry and would leave the list with more distinct entries than that fails with HTTP 400, and `error.details.error_code` is `plugin_limit_exceeded`.

Since `plugin_ids` is the Bundle's complete list, the count of 200 covers the entries you are keeping as well as the new ones. It counts distinct entries, and it is tied to requests that add one.